`/search-terms` is a slash command in Windsor.ai for Search Ads, a plugin for Claude made by Windsor.ai. It finds search terms that spend without converting on Google Ads or Microsoft Ads (Bing Ads). Those terms are then added as negative keywords, a step that happens after the user approves it.